`session.thread_idled` and `session.status_idled` report a budget cap at two levels of a multiagent Claude Managed Agents session. The first is sent for a child (subagent) thread that paused because the session reached its cap. The second is also sent when the whole session pauses, and the stream's `session.status_idle` event then carries `stop_reason: budget_reached`. There is one exception: if another thread is waiting on a tool ask, the ask outranks the cap at the session level.